**Non-retryable 4xx `APIError`: sending versus reading (Managed Agents, Python)**

A non-retryable `APIError` is any 4xx other than 408, 409 and 429, and the Claude Managed Agents reference loop reacts according to the operation. On `sessions.events.send`, 401 and 403 are raised, and the rest are logged while the event is dropped. Around `sessions.events.stream`, `sessions.retrieve` and `sessions.events.list`, every one of them is raised:

```python
if 400 <= status < 500 and status not in (408, 409, 429):
    raise
```

`status` is the error's `status_code`. The loop runs on the beta sessions API and needs Python 3.11+ and `anthropic` 2.19.0+.